Get Tunnel Certificate, an endpoint in the research-preview Tunnels API of the Claude API, takes two path parameters, and both are strings. `tunnel_id` is the ID of the tunnel and has the form `tnl_...`. `certificate_id` is the ID of the certificate and has the form `tcrt_...`. They fill the two placeholders in the request path:

```
GET /v1/tunnels/{tunnel_id}/certificates/{certificate_id}
```

The call also requires the `anthropic-beta: mcp-tunnels-2026-06-22` header, and the API may change without a deprecation period.